**My manager wants a yes or no: our Claude Fable 5.1 client is strictly append-only, so zero changes needed for prefix checks?**

Yes, if two conditions hold. Append-only means returning assistant turns exactly as received, reusing one copy of `system` and `tools` per conversation, and adding updates only as new messages at the end. That satisfies the prefix check, which verifies that the content before each thinking block is unchanged, provided that nothing rewrites your requests on their way to Claude. The second condition applies if you use the MCP connector: your code must also pin each MCP server's tool list. Confirm that no intermediate layer alters requests, confirm pinning if the connector is in play, and then the answer is yes.